Sixteen tools, spread over IP geolocation, IP security, abuse contact lookup, ASN data, timezone lookups and conversions, astronomy data, and user-agent parsing, come together in one plugin on the Claude marketplace. That plugin is the IPGeolocation.io MCP Server, published by ipgeolocation.io as its official MCP server, and the count of 16 is the one that its listing gives.